The Managed Agents API, currently in beta, provides the API support for self-hosted workers. A self-hosted worker claims Claude Managed Agents sessions from a queue so that they run in a sandbox that you operate. The API is offered on the Claude API and Claude Platform on AWS, and it requires this beta header:

```
managed-agents-2026-04-01
```